Kenji, an IT contractor, wrote a loop that applies the same Claude Tag settings to a list of Slack conversations. Most calls succeed, but one keeps failing with HTTP 400. That entry turns out to be a multi-person direct chat among a few designers, not an ordinary channel.

The failure is expected behavior of the Update Slack Channel endpoint, a beta part of the Claude API at `POST /v1/organizations/claude_tag/slack_channels/{id}`. The endpoint changes the settings that a Slack channel stores, but a group direct message takes no settings, and an update aimed at one returns 400.

Retrying won't help, and neither will trying different setting values, because the refusal comes from the kind of conversation. Kenji should remove group direct messages from his list and run the update only on channels.